A recruiter, Ines, expected Claude to take notes in her team debrief, but it never showed up in the call. The help desk technician wants a specific cause rather than telling her to try again.

The Compliance API activity feed (`GET /v1/compliance/activities`) provides one. The technician filters with `activity_types[]=meeting_assistant_updated` and finds the record for the Claude Meetings assistant whose `action` is `join_failed`. On that record, `join_failure_reason` says why the assistant did not join. Its values are `assistant_error`, `audio_check_failed`, `not_admitted`, `stopped_before_join`, `unspecified`, `verification_challenge` and `wrong_account`. An excerpt:

```json
{
  "type": "meeting_assistant_updated",
  "action": "join_failed",
  "join_failure_reason": "not_admitted"
}
```

The field is set only when `action` is `join_failed`, so records with actions such as `joined` or `ended` do not have a value for it.